Marta is writing a small client for her company's finance tooling and wants to know which envelope fields to model before she parses who consumed the most tokens last month. Her organization is on a Claude Enterprise plan, so she can call the legacy per-user token usage report, `GET /v1/organizations/analytics/user_usage_report`, with an API key that has the `read:analytics` scope. The request accepts an optional `anthropic-version` header. The response has five top-level fields: `data` (the rows), `data_refreshed_at`, `has_more`, `next_page` and `organization_id`, which is the ID of the organization.

```bash
curl -G https://api.anthropic.com/v1/organizations/analytics/user_usage_report \
    -H 'anthropic-version: 2026-10-21' \
    -H "Authorization: Bearer $ANTHROPIC_API_KEY" \
    -d 'starting_at=2026-09-01T00:00:00Z'
```

Because this endpoint is legacy, a brand-new integration should use `GET /v1/organizations/analytics/usage` in the Usage and Cost Analytics API instead.